**Q: I assumed deletes don't count as writes for throttling. Our Claude Tag cleanup script fired off a pile of `DELETE` calls and started failing partway through. Why?**

Deletes do count. In the Claude Tag API (beta, Claude Enterprise organizations only), a "change" means any `POST` or `DELETE`, and both methods spend the same per-organization change budget. The budget permits a burst of 60 requests and then refills steadily at 1 per second. A script that sends deletes faster than that empties the burst, and each change over the limit comes back as `429 Too Many Requests`. Pace the cleanup at about one change per second once the burst is spent. `POST` requests that your organization sends at the same time reduce what is left for the deletes.